**Pasted a Claude Managed Agents environment snippet into my Java file without its header, and three class names are red in the IDE. What's missing?**

Creating a cloud environment with limited networking uses three types from the Anthropic Java SDK, and they share the package `com.anthropic.models.beta.environments`:

```java
import com.anthropic.models.beta.environments.BetaCloudConfigParams;
import com.anthropic.models.beta.environments.BetaLimitedNetworkParams;
import com.anthropic.models.beta.environments.EnvironmentCreateParams;
```

`EnvironmentCreateParams` is the argument to `client.beta().environments().create(...)`. `BetaCloudConfigParams` goes into its `.config(...)`, and `BetaLimitedNetworkParams` goes into the cloud config's `.networking(...)`. Note that `EnvironmentCreateParams` has no `Beta` prefix even though it sits in the beta package. The classes ship in the Maven artifact `com.anthropic:anthropic-java`.